`skillScanningEnabled` is the key that turns on skill scanning, the check for malicious user-added skills and plugins, in Claude Desktop on third-party (3P). In Claude Desktop 20.12914.0 or later, the key has a second effect that concerns memory. While its value is `true`, Claude doesn't save a memory note that a model couldn't check.